What Claude can see in a person's Clear Street accounts is bounded by that person's Studio permissions, and Clear Street's own services check each request against the person's entitlements. Signing in uses the login that the person already has for Studio. These access and security terms are stated in the Claude marketplace listing for the Clear Street Studio connector.